**Q: Give me the honest pros and cons of turning effort up on Claude Fable 5.**

Effort is the setting that trades intelligence against latency and cost, and raising it cuts both ways. In its favor, higher effort on Claude Fable 5 often yields excellent verification behavior, sophisticated reasoning and the most rigorous output. Against it, on routine work the model can gather more context and deliberate longer than the task needs. Renaming a variable, for example, doesn't call for the depth that a hard design problem rewards. Save the higher settings for work where rigor matters, and use `medium` or `low` for routine jobs on Claude Fable 5.